Projects is a feature included in Claude for Education, the plan that students use through a university-sponsored account. With Projects, a user creates multiple related conversations and organizes them together, and those conversations draw on a shared knowledge base. A student could, for example, keep the chats about one research paper in a single project. Universities may customize features on the accounts they sponsor, so the campus IT department can provide any institution-specific guidelines.